**Cache hit (Claude API prompt caching)**

A cache hit occurs when a Claude API call repeats the content and the `cache_control` parameter of an earlier call that already created a prompt cache entry. The call reads from the cache instead of processing all the tokens again. This is the point where the performance benefit of prompt caching shows up. In the Claude Cookbook tutorial of August 14, 2024, the cache hit on `claude-sonnet-4-5` took 3.66 seconds, compared with 6.86 seconds for the non-cached call.